Several engineers at a logistics firm on a Claude Team plan tell the organization's owner that they prefer plain text answers from their connected project tool and find the embedded boards distracting. The owner doesn't want to remove the tool entirely.

Those boards come from interactive connectors, which render live apps in Claude conversations, and they can be controlled separately from the connector itself. Team and Enterprise owners can disable the specific tool calls that render interactive connectors in Organization settings > Connectors. The connector stays enabled, and its text-based tool functionality continues to work normally. Team and Enterprise users who want this change ask their organization owner to make it, as the engineers did.

Individual users take a different route: they can disable specific connector tools through the "Search and tools" menu in a conversation.